**Q: Just set up a Slack channel through the Claude Tag API and sent only instructions. Is Claude on or off there now?**

The channel object can't tell you on its own. Since you stored no on/off value, the response includes this in `settings`:

```json
"enabled": null
```

A `null` here means the channel inherits whether Claude is on. It says neither "on" nor "off." Claude Tag channels inherit from their workspace, and workspaces inherit from the organization's Slack defaults in claude.ai. To learn the real state, read what applies in the channel instead of relying on its stored settings. Remember too that setup doesn't add Claude to the channel in Slack. The Claude Tag API is in beta for Claude Enterprise organizations only.